Walking through a Managed Agents session's resources one page at a time means carrying a cursor from each response into the following request. Each response from `GET /v1/sessions/{session_id}/resources` can include an opaque string in `next_page`, and a null there signals the end of the results. The client copies a non-null value into the optional `page` query parameter. This is how pagination works on List Session Resources, a beta endpoint of the Claude API.